CKAN MCP Server, the Claude marketplace plugin for CKAN-based open data portals, has two DataStore tools: `ckan_datastore_search` and `ckan_datastore_search_sql`. Its listing says that DataStore queries are for tabular data analysis. The server also includes a tool named `sparql_query`, which is the only one of its 20 listed tools whose name does not start with the `ckan_` prefix.